Cox Communications, according to a Claude customer case study published June 29, 2026, earned a 7x return on its first year of AI investment while working with Claude. The same case study lists three marketing results: speed to market was 55% faster, campaign efficiency was 40% higher, and B2B (business-to-business) marketing conversion showed an early indication of a 2-point lift. The conversion figure is presented as an early signal rather than a settled result.